**Webinars follow the meeting flow in Zoom RTMS**

Connecting to a Zoom webinar over RTMS involves the same signature, the same connection flow and the same protocol as connecting to a meeting. That sameness extends to the payload. Code that searches for a `webinar_uuid` field is looking for the wrong thing, a mistake noted in the RTMS troubleshooting guide of the partner-built Zoom plugin from Anthropic's knowledge-work-plugins repository. The field that webinar payloads actually carry is `meeting_uuid`.